**I've heard we get three days before unwritten Sealed Safety Data is lost if our S3 bucket rejects writes. Is that true everywhere?**

Only on Claude Platform. With Enterprise Frontier Safeguards (beta) and an Amazon S3 bucket, Anthropic deletes Sealed Safety Data (the encrypted prompts, responses, and model reasoning) that hasn't reached your bucket. On Claude Platform, that deletion happens about 72 hours after the request. On any other platform, it can come as early as about a day after the request.

Anthropic retries the failed writes for a limited time, and it doesn't redirect the data to Anthropic-managed storage as a fallback. Because of that deletion, tell your Anthropic account team as soon as you notice that writes are failing.